A translation agency builds glossaries by having Claude read lengthy appliance manuals online, and only the terminology matters. Its developer stuck with the oldest page-reading option after a colleague said Microsoft Foundry supports nothing newer. The agency's deployment, though, is hosted on Anthropic.

The colleague's rule applies to Foundry deployments hosted on Azure, which are limited to `web_fetch_20250910`. Deployments hosted on Anthropic offer the web fetch tool through the Messages API on all models and support every version, including the latest:

```json
{"type": "web_fetch_20260318", "name": "web_fetch"}
```

This version suits long manuals because of dynamic filtering: with Claude 4.6 and later models or Claude Mythos Preview, Claude can run code that discards irrelevant content before it reaches the context window, reducing token use. Because of that filtering, `web_fetch_20260209` and later versions are not eligible by default for the Legacy ZDR or EFS ZDR zero data retention arrangements.